For PHP and Ruby, setting up Claude Platform on AWS means installing two packages in one command: Anthropic's SDK and a package from the AWS SDK. A PHP developer runs `composer require anthropic-ai/sdk aws/aws-sdk-php`. A Ruby developer runs `gem install anthropic aws-sdk-core`. The AWS-side companions are therefore `aws/aws-sdk-php` in PHP and `aws-sdk-core` in Ruby.